# Troubleshooting: unexpected charges in an async tools session

Applies to Claude Managed Agents (beta, header `managed-agents-2026-04-01`) sessions created with `async_tools` set to `{"type": "enabled"}`. In these sessions the agent makes tool calls from short scripts that it writes, and a script can remain open after the agent stops.

## The list cost is higher than the session budget

This outcome is possible by design. The server checks a session budget at two moments: before each model request, and when a script makes a call. Reaching the cap doesn't necessarily end work that is already open, so the list cost can move past the budget. Choose the amount with that margin in mind, and set it when you create the session, since a budget can't be added afterward.

## Runtime kept growing after a refusal or an error

Look for open scripts. Stopping the agent doesn't stop runtime from accruing while those scripts keep working. A pause isn't a guarantee either, because runtime can accrue while the server has the scripts paused.

## Each model request has more input tokens than before

Async tools bring two server-provided tools, one for starting scripts and one for waiting. Their definitions are part of the input tokens on every model request.

## There are more model requests than expected

Compare the requests with script output. Each time a script gives output, the agent can read it in a new model request.

## Turning the feature off for this session

The `async_tools` setting can't be changed after creation. The choice is made anew for each session that you create.